**User says she deleted the chat in Google Sheets. Can the API confirm that?**

It can't. Deleting a conversation in the Claude add-ins for Google Docs, Google Sheets, or Google Slides happens only on the client, and the same is true of Claude for Microsoft 365 in Excel, PowerPoint, Word, and Outlook. The Compliance API for Claude Enterprise organizations returns these conversations as local sessions (`/v1/compliance/apps/sessions/local`), and the deletion is not reflected there.

Local session objects have no `deleted_at` field, so a deleted conversation and a kept one carry no marker that tells them apart. The session staying in the list is not evidence against her account: it remains listed until retention removes it.